The etoro connector for Claude lets a user put questions to Claude about a linked etoro account and about the markets. On the account side, the user can ask about their portfolio, open positions and balances. On the market side, the questions can cover live and historical prices across stocks, ETFs, crypto and commodities. A user can also ask how etoro's Popular Investors are positioned.